**Where do I go to connect our Google Cloud project to our Anthropic organization? And can I undo it if I change my mind?**

You do the linking in the Verification Portal at portal.anthropic.com. The work is split between two places: you identify the account in the portal, and an admin of the cloud account runs a short setup inside your cloud. This applies to an AWS account, a Google Cloud project, or an Azure subscription. What you end up with is called a linked cloud account.

Undoing it is not self-service. Once the account is linked, you can't unlink it yourself, and you have to contact your Anthropic account team or Anthropic support to have that done.